**Can I get token counts, cost, or workspace paths out of the Compliance API session endpoints?**

No. Neither the local session endpoints (sessions on users' machines) nor the remote session endpoints (sessions in the cloud) of the Claude Enterprise Compliance API return token usage or cost. They also leave out host and device metadata, such as terminal type and workspace paths.

OpenTelemetry logging for Cowork and Claude Code supplies both kinds of data, streamed to an OTLP collector that you run. If usage and spending are what you want, there is a second route: the Claude Enterprise Analytics API provides token usage and cost.